Letting the server do the clearing avoids a history edit on certain Claude models, while deleting identical content in application code creates one. With server-side context editing or compaction on the Claude API, the request the client transmits is left as it was, and the reduction happens on the server. With a client-side trim, the transmitted messages themselves differ. The mechanism that draws this line is the preserved-thinking check, which compares the conversation as sent on the models that run it.